Priya moved from teaching sixth grade to eighth grade this year. Her students can spot a metaphor but cannot say what it does, and she is unsure what their essays should now include. The typical ELA arc for grades 6–8 in Anthropic's `k12-lesson-plan-creation` skill, included with Claude for Teachers, covers both points.

Its Vocabulary & Craft phase takes 1–2 Tier 2 words (the lesson's target vocabulary) plus one craft focus, and students "analyze effect, not just identify." Its Writing Task follows the structure claim + evidence + reasoning. That structure is modeled for students in grades 6–7, and a counterclaim is expected by grade 8. In Priya's former sixth-grade class the structure would have been modeled, while her eighth graders' writing should now include a counterclaim.